Four months of the Claude Max 5x Plan, valued at approximately $400, went to each winner. Nobody could win more than one prize, and a winner could neither swap the subscription for something different nor hand it over to another person. That prize and those restrictions came from the Official Rules of the Claude 4 Invite Sweepstakes, held by Anthropic in 2025.